Hackathon organizers offer a helper bot that generates starter code for teams. Many projects call a language model, and mentors keep fixing the model value in the generated code by hand. The organizers want the bot to write the right value from the start.

When Claude has to specify a model string for an LLM-powered app, give it both the model's name and its model ID in the prompt. The model ID is the exact string passed as `model` in a Claude API request. For Claude Opus 5.6 it is `claude-opus-5-6`. In the Python SDK:

```python
client = anthropic.Anthropic()

message = client.messages.create(
    model="claude-opus-5-6",
    max_tokens=1024,
    system="When an LLM is needed, please default to Claude Opus 5.6 unless the user requests otherwise. The exact model string for Claude Opus 5.6 is claude-opus-5-6.",
    messages=[
        {"role": "user", "content": "Write starter code for a trivia-question generator."}
    ],
)
```

The wording sets a default while letting a team request a different model. To default to another model, substitute its name and ID.